While reviewing a hotel concierge product, an engineer asks where the booking-system secrets that the agents use actually end up. The company's other services all keep theirs in a central secrets service, and she wants these to live there too.

A self-hosted Claude Managed Agents server, left at its default, stores the secrets of vault credentials in its own database. Adding a `secret_store` section to the server's settings file changes that. From then on, the server writes the secret of each new vault credential to the secret manager, under a name prefix reserved for the server, and the database holds only a reference.

```yaml
secret_store:
  type: aws_secrets_manager
  region: us-east-1
  prefix: cma-server/prod/
```

These settings should be chosen once. If the section is removed, or `type`, `prefix` or `region` changes, the server stops finding the secrets it wrote earlier until the old values are restored.